# How to ask Claude Tag for a one-off Slack recap

A one-off recap from Claude Tag is a single summary of Slack conversation that you missed. It suits moments such as waking up to a thread that reached forty replies overnight, or returning to a channel that you skipped for a week. Post the request as a Slack message in a channel that Claude is in.

**1. Decide how to bound the request.** Choose a time window, one thread, or a grouping. A bounded request brings back a summary in a shape that you can check.

**2. For a stretch of time, name the starting point.** This prompt limits the recap to the channel's messages from Monday onward:

```text
@Claude catch me up on this channel since Monday.
```

**3. For a single long thread, ask about outcomes.** This prompt keeps Claude to one thread and asks for both the decisions and the unresolved items:

```text
@Claude what got decided in this thread, and what's still open?
```

**4. For a missed week, ask for a grouping.** This prompt organizes the week by subject:

```text
@Claude summarize what I missed last week, grouped by topic.
```

**5. Check the result against the bound.** If you asked about one thread, compare the listed decisions with that thread. If you asked for topics, confirm that the subjects you know about appear under a heading.